Mei is a product designer who drew a button in Figma last year. Her developer colleague built that button in code, yet nothing records that the two are the same thing. She wants each drawn piece linked to the piece of code that implements it.

In the Figma plugin for Claude Code, the command for this is:

```
/code-connect-components
```

It establishes mappings between Figma components and their implementations in the codebase. Mapping Figma components to an existing codebase via Code Connect is one of the plugin's key features, and it is the link that Mei is missing. For her button, the plugin's marketplace listing has a related example prompt that her colleague can type in Claude Code: "Connect my Button component to its Figma counterpart".